**Review of a First-Week Plan for Computer Use**

A new user drafted a plan for computer use, the feature that lets Claude click, type, and navigate apps from Claude Cowork and Claude Code. The reviewer's comments follow each item.

**Plan: "Run it on my Windows PC and my Mac with a Pro plan."**
This works. Computer use is in beta for Pro, Max, and Ultra plans, in the Claude Desktop application for both macOS and Windows.

**Plan: "Start with a long multi-step workflow and not watch it, since it's sandboxed."**
The premise is wrong. No sandbox sits between Claude and the desktop, apps, or browser. Anthropic's system scans for signs of prompt injection and Claude can be stopped at any point, but no safeguards are perfect. Begin with trusted apps and simple research or organizing tasks, make prompts specific, and monitor the work, especially early on.

**Plan: "Claude will take over the Mac's screen on its own."**
On macOS 15 or later, background work is the default. For takeover, set "How Claude uses the apps you allow" to "Full control." The option is in the Computer use section of Settings > Capabilities or, failing that, in Settings > System under This computer.

**Plan: "Cowork starts with no memory of my chats."**
Cowork in the cloud shares chat memory, which can be viewed, edited, and deleted at any time. Topics like health information stay unsaved unless "Include sensitive topics in memory" is on in Settings > Your Claude (Settings > Memory in the older Settings layout). Claude never saves government ID numbers, criminal history, financial account numbers, or immigration status.